Beyond market data, the Invezgo connector can read information from the user's own Invezgo account. It reads the portfolio, unrealized gain/loss, watchlists, trading journal and trade summary. The stated purpose is to let Claude analyze the user's actual positions. "Summarize my portfolio performance" is an example prompt from the Claude marketplace listing, and the listing says the connector never changes the account.